**Enumerating and removing an organization's external keys in Go**

To see an organization's external keys from Go, request GET /v1/organizations/external_keys, which the Anthropic Go SDK hands back as a `*pagination.PageCursor[anthropic.BetaExternalKey]`. The beta method for this is `client.Beta.Organization.ExternalKeys.List`, and its query type is `anthropic.BetaOrganizationExternalKeyListParams`. Removing one of those keys means sending DELETE /v1/organizations/external_keys/{external_key_id}, whose result is an `*anthropic.BetaOrganizationExternalKeyDeleteResponse`. That request is made by `client.Beta.Organization.ExternalKeys.Delete`, given the context and the key's ID.

```go
// query: anthropic.BetaOrganizationExternalKeyListParams
page, err := client.Beta.Organization.ExternalKeys.List(ctx, query)

resp, err := client.Beta.Organization.ExternalKeys.Delete(ctx, externalKeyID)
```